Whether a Claude Managed Agents agent's web searches are approved automatically or wait for confirmation is a per-tool choice. Three options are available for it in Terraform: `always_allow`, `always_ask` and `auto`. The Anthropic Terraform provider, currently in public beta, places the choice in the `anthropic_beta_agent` resource, inside the web search configuration of the `agent_toolset_20260401` toolset, as `tools.agent_toolset_20260401.configs.web_search.permission_policy`.

```terraform
# inside tools.agent_toolset_20260401.configs.web_search
permission_policy = { always_allow = {} }
```